Before starting a Google Cloud Storage bucket setup for Enterprise Frontier Safeguards (EFS, in beta) on Claude Platform, confirm that you have a way to connect the bucket, and contact your Anthropic account team first if you don't. To check, open the Data retention page in the Claude Console, choose **Organization** at the top, and see whether **Google Cloud Storage** is selectable under **Connect storage**.